As of July 2, 2024, a developer who wanted to include a JPEG, PNG, GIF or WebP image in a Claude API request had to encode it in base64 and place it as a content block within the `messages` array. A reference answer in the Claude Cookbook's guide to retrieval augmented generation (RAG) set out this requirement. The Claude 3.5 Sonnet judge failed a generated answer that listed the four formats correctly but claimed that image files could be uploaded directly.